Elif has never configured any of the claude-for-legal plugins, and legal-builder-hub is her first. As a new legal team lead, she plans to add more later and wonders whether each will ask about her company separately.

They are not meant to. The cold-start interview of legal-builder-hub, in Anthropic's anthropics/claude-for-legal repository, checks for `~/.claude/plugins/config/claude-for-legal/company-profile.md`. If the file is absent, Claude treats this as the first plugin she has set up. After the orientation and fork, it asks the company questions and writes her answers to the shared profile, following the template at `references/company-profile-template.md` in the plugin root. It then continues with the plugin-specific questions.

Claude is also instructed to tell her: "I've saved your company profile — the other legal plugins will read it and skip these questions."